**Q: I'm writing down every URL our backend calls. What's the address for Claude's Messages API on Amazon Bedrock, and is it one global host?**

The host name carries the AWS region, so it changes with the region you call. Claude in Amazon Bedrock serves the Messages API on the `bedrock-mantle` endpoint, which follows this pattern:

```
https://bedrock-mantle.{region}.api.aws/anthropic/v1/messages
```

Replace `{region}` with your region. In `us-east-1`, the full address is:

```
https://bedrock-mantle.us-east-1.api.aws/anthropic/v1/messages
```

The request body you send there has the same shape as a Claude API request body, with fields such as `model`, `max_tokens` and `messages`. Streamed responses use standard SSE (server-sent events).